A researcher wants moderate reasoning from most models in Claude Code but no ceiling when she uses Sonnet 4.6. A per-model cap handles this: she adds `maxEffortLevel` (v2.1.267 or later), the effort-level cap, to that model's entry under `modelSettings`.

```json
{
  "maxEffortLevel": "medium",
  "modelSettings": {
    "claude-sonnet-4-6": {
      "maxEffortLevel": "max"
    }
  }
}
```

This caps every model at `medium`, and `"max"` exempts Sonnet 4.6. The per-model entry replaces the top-level key only inside the settings source that sets both, such as her user settings or one managed source. Caps from other sources remain in force. If her organization's managed settings cap effort at `high`, the `"max"` in her user file doesn't lift that, and Sonnet 4.6 is still capped at `high`.